Building a chain of backup models for refused Claude API requests starts with a lookup, because only certain models are allowed. Pick up to three different ones that your account can access, and leave out the model the request already targets. Too many entries, a repeat, the requested model or an unpermitted model each produce a 400 `invalid_request_error` from the server-side fallback beta. The choices for `fallbacks` are listed in `allowed_fallback_models`, found on `GET /v1/models/{model}`.